A 600-second token lifetime, the `workspace:developer` OAuth scope, and one exact AWS role ARN can be expressed together in a single JSON object for Claude API Workload Identity Federation (WIF). The placeholder IDs stand for the issuer (`fdis_...`), service account (`svac_...`), and workspace (`wrkspc_...`):

```json
{
  "name": "prod-inference",
  "issuer_id": "fdis_...",
  "match": {
    "subject_prefix": "arn:aws:iam::123456789012:role/inference-worker",
    "audience": "https://api.anthropic.com"
  },
  "target": { "type": "service_account", "service_account_id": "svac_..." },
  "workspace_id": "wrkspc_...",
  "oauth_scope": "workspace:developer",
  "token_lifetime_seconds": 600
}
```

That object is a federation rule, here called `prod-inference`.